An organization with data spread over several databases may want its people to analyze that data by chatting with an enterprise chatbot. For that to work, the chatbot has to connect to multiple databases across the organization. The Model Context Protocol (MCP), an open-source standard for linking AI applications to external systems, can enable these connections.